**Beta badge and Beta token on a tunnel's page in claude.ai**

A **Beta** badge or a **Beta token** on an MCP tunnel's page in claude.ai identifies a research preview tunnel. A page without a **Connect tokens** section signals the same thing. If you have such a tunnel and want to run it on several clusters or hosts in Claude Enterprise, read "Upgrading from research preview" first.